A standup update built from a person's own recent Slack activity can be generated in Claude Code with the Slack plugin from Anthropic's `knowledge-work-plugins` GitHub repository. No channel or topic is passed in, since the update is based on the user's recent activity in Slack. The command that does this is the only one of the plugin's five with no argument:

```
/slack:standup
```